**Does chat in the Zoom Video SDK for Web support direct messages as well as messages to the whole session? I believe it does both.**

It does. Get the chat client with `client.getChatClient()`, then call `send(text)` to message everyone or `sendToUser(userId, text)` for a private message to one user. Incoming messages arrive through the `chat-on-message` event, which you register on `client` itself. Its payload carries the author in `sender.name` and the text in `message`. The partner-built Zoom plugin's video-sdk/web skill, in Anthropic's knowledge-work-plugins repository, uses this example:

```javascript
const chatClient = client.getChatClient();

await chatClient.send('Hello, everyone!');
await chatClient.sendToUser(userId, 'Private message');

client.on('chat-on-message', (payload) => {
  console.log(`${payload.sender.name}: ${payload.message}`);
});
```